`concurrency: ant-apply` and `ref: main` work as a pair in a GitHub Actions job that runs `ant apply` against the Claude API. The first allows one apply at a time. The second checks out the tip of `main`, so a queued run begins with the previous run's commit of the lockfile, `claude-lock.json`.

```yaml
concurrency: ant-apply
steps:
  - uses: actions/checkout@v5
    with:
      ref: main
```

The `ant` CLI's own protection is limited: it stops a second run only when user, machine and lockfile are all identical.